To state the version in a cURL request to Claude Models on Google Cloud (Google managed), put it in the body and skip the header. Two values are available, API version `2026-10-21` and `vertex-2023-10-16`, and the field that carries the chosen one is `anthropic_version`.

```json
{
  "anthropic_version": "2026-10-21",
  "max_tokens": 1024,
  "messages": [{"role": "user", "content": "Hey Claude!"}]
}
```